**`mcp_server_url` on `mcp_server_managed_auth_updated`**

`mcp_server_url` records the origin of an MCP server at the time its enterprise managed authorization (auto-connect) settings changed. The field is part of the `mcp_server_managed_auth_updated` activity in the Claude Compliance API feed (`GET /v1/compliance/activities`). An origin here means scheme, host and port, with the default port omitted. The path is never included. The value is null when it is not available, and also on activities recorded before the field was limited to the origin.